A volunteer who coordinates a community food bank wants an agent to prepare the week's pickup list every Sunday evening. He cannot remember whether Sunday is day 0 or day 7 in the schedule string.

Either number works. In the Anthropic Terraform provider's `anthropic_beta_deployment` resource, `schedule.cron.expression` is a 5-field POSIX cron expression, with fields in this order: minute, hour, day-of-month, month, day-of-week. Day-of-week runs from 0 to 7, and both 0 and 7 mean Sunday. As a reference point, "0 9 * * 1-5" means weekdays at 9am. For Sundays at 6pm he writes:

```terraform
schedule = {
  cron = {
    expression = "0 18 * * 0"
    timezone   = "UTC"
  }
}
```

Writing "0 18 * * 7" would name the same day.